**`/status` on Amazon Bedrock**

`/status` is the Claude Code command that shows the resolved AWS region when you use Amazon Bedrock. The resolved region is the one Claude Code settled on after checking `AWS_REGION`, `AWS_DEFAULT_REGION`, the active AWS profile, and finally the `us-east-1` default. If the region came from your AWS config files or from that default fallback, the `/status` output also notes where it came from.